**In sample code for Zoom Meeting SDK signatures, the issued-at time is two hours in the past. Is that deliberate, to meet some minimum gap that Zoom enforces?**

Yes, it is deliberate. The Meeting SDK authorization reference in the Zoom plugin, part of Anthropic's knowledge-work-plugins repository, says Zoom requires `exp - iat >= 2 hours`, where `iat` is the JWT's issued-at timestamp and `exp` is its expiration timestamp. Moving `iat` back by 7200 seconds satisfies that requirement, which lets `exp` fall only 10 seconds after generation and keeps the token short-lived:

```javascript
const iat = Math.floor(Date.now() / 1000) - 7200; // 2 hours in the past
const exp = Math.floor(Date.now() / 1000) + 10;   // 10 seconds from now
```

With these values the gap between the claims is 7210 seconds, slightly more than 2 hours.